Setting up federated authentication to the Claude API raises practical questions: which environment variables to set, which validation rules apply, how a profile is configured and what an error means. A developer meets variable names such as `ANTHROPIC_FEDERATION_RULE_ID`, `ANTHROPIC_ORGANIZATION_ID`, `ANTHROPIC_SERVICE_ACCOUNT_ID` and `ANTHROPIC_WORKSPACE_ID` along the way. These topics all belong to Workload Identity Federation (WIF), which relies on short-lived tokens from the developer's own identity provider. Claude Platform specifies the variables, rules, profile configuration and errors in the WIF reference.